Running outside the sandbox doesn't exempt web search and web fetch from an environment's network rules in Claude Managed Agents (beta). Under `limited` networking, an environment that lists no hosts, such as one configured only with `{"type": "limited", "allow_package_managers": True}`, leaves those two tools without search results or pages. The fix is to add each host the agent needs to the environment's host list, named `allowed_hosts` (`AllowedHosts` in C# and Go, `allowedHosts` in Java and PHP).